A developer at a document-summarization company is building an internal dashboard for Anthropic's investigation requests and needs to know what to parse.

Enterprise Frontier Safeguards (beta) calls each request a Safety Case. On Amazon S3, it lands in your Case bucket at `review-cases/<id>.json`:

```json
{
  "schema_version": 1,
  "id": "rvc_01Hq3Zt8KpWv5NcR2yLbXs7D",
  "status": { "type": "open" },
  "created_at": "2026-11-23T18:42:07Z",
  "updated_at": "2026-11-23T18:42:07Z",
  "workspace_id": "wrkspc_01AbCdEfGhJkLmNpQrStUvWx",
  "policy_categories": ["cyber"],
  "enforcement_action": null,
  "transcripts": [
    {
      "item_id": "msg_01XFDUDYJgAACzvnptvVoYEL",
      "object_key": "transcripts/flagged/4da8b33b-8235-3151-ffb5-1e5cc2230505/MESSAGE_SOURCE_PUBLIC_API_SAMPLING_CALL-msg_01XFDUDYJgAACzvnptvVoYEL.json"
    }
  ],
  "derived_data_object_keys": []
}
```

The `id` starts with `rvc_` and names both this file and your response file. The Safety Cases API uses the same ID, so it suits a dashboard key. Both timestamps are UTC. `workspace_id` starts with `wrkspc_`, or is `null` if the messages name no workspace. `derived_data_object_keys` lists the keys of extra files Anthropic adds, and is empty when there are none. A later `schema_version` can add fields, so the parser should tolerate new ones.